A florist opens an order-notes app, sees "waiting for approval" still spinning, and emails support. She had been sent to Claude to approve paying for her shop's usage, but the app never heard back.

In linked billing (Claude Platform OAuth, beta), three situations produce no callback at all:

- The person closed the approval page.
- The `request_uri`, which comes from the app's pushed authorization request, had expired. It lasts 10 minutes from creation.
- The `request_uri` had already been used, and each one works once.

In the last two, the approval page shows an error and doesn't return the browser to the app. The app can't tell which of the three occurred, and no connection is made in any of them. The spinner should give way to a retry button that creates a new pushed authorization request and sends the florist to approve again.